Rosa maintains a tutoring app built on Claude. Over several months her team created a number of memory stores, and nobody kept a reliable record of them. Her spreadsheet of names is out of date, and she wants the real inventory from Anthropic's side.

The Claude API has an endpoint for this: List Memory Stores, called as `GET /v1/memory_stores`. It is a beta endpoint, so Rosa's request sends the beta header with the value `agent-memory-2026-07-22`:

```bash
curl https://api.anthropic.com/v1/memory_stores \
    -H 'anthropic-version: 2026-10-21' \
    -H 'anthropic-beta: agent-memory-2026-07-22' \
    -H "Authorization: Bearer $ANTHROPIC_API_KEY"
```

The method is GET, and every query parameter is optional. The response contains a page of stores in `data` and a `next_page` value for continuing through the rest.